The `anthropic_effective_spend_limits` data source in the Anthropic Terraform provider, which is public beta software, returns a read-only list called `items`. Each item carries two read-only nested attributes, `scope` and `source`, and both are built from an identical set of seven variants: `organization`, `organization_service`, `rbac_group`, `seat_tier`, `usage_tier`, `user` and `workspace`. For `usage_tier`, `user` and `workspace`, the schema describes the variant as a scope type whose value is always that name.